On Monday morning the nightly report job at a furniture retailer turned out to have failed, and Lucía, the on-call engineer, wonders whether somebody altered the key it uses over the weekend. Asking around in chat has produced no answer.

She can check the Claude Compliance API activity feed for `platform_api_key_updated`, the type recorded when an API key is updated:

```
GET /v1/compliance/activities?activity_types[]=platform_api_key_updated
```

`api_key_id` gives the tagged ID of the updated key, which she compares with the job's key. The optional `updates` array describes what changed. In every entry, `type` names the changed field as `"name"`, `"status"`, `"workspace"` or `"unspecified"`, and the strings `previous_value` and `current_value` show the field before and after. An entry whose `type` is `"status"` or `"workspace"` would show Lucía the old value alongside the new one.